**Claude and language translation**

Claude, from Anthropic, knows more than a dozen languages and can translate between them. The results come with varying degrees of success, so quality is not uniform across languages. English is the language that Claude is best at, and the reason is its training data, the text that it learned from.